A technician at a sequencing core has a run accession, SRR6357070, and needs its reads as FASTQ files in a local folder. The usual download from ENA failed, so he has to go to SRA itself.

For this fallback, the GEO/SRA data acquisition reference in the bio-research plugin's nextflow-development skill (anthropics/knowledge-work-plugins) uses two SRA tools commands in order: `prefetch` first, then `fasterq-dump`. Both run inside a conda environment called `sra_tools`, which he creates beforehand:

```bash
conda create -n sra_tools -c bioconda sra-tools

conda run -n sra_tools prefetch SRR6357070
conda run -n sra_tools fasterq-dump SRR6357070 -O ./fastq
```

Each command takes the same run accession, and the second adds `-O ./fastq` to point its output at the `./fastq` directory. The reference presents this route for the situation where ENA downloads fail, since ENA is the skill's normal and faster source for FASTQ files.